**Q: Running Claude Sonnet 5.5 with `"between_tools"` thinking, and it won't take `block_binding`. Which type should I pair it with?**

Use `adaptive`. The `block_binding` object sets how the Claude API enforces preserved thinking, the check that the conversation before a replayed `thinking` block is unchanged. On a model that runs this check, `block_binding` goes with thinking type `adaptive`. Claude Sonnet 5.5's `"between_tools"` type rejects it, so switch the type for those requests:

```json
"thinking": {"type": "adaptive", "block_binding": {"prefix_mismatch_behavior": "drop_block"}}
```

Don't assume `enabled` is a safe substitute across models, since it returns a 400 on Claude Fable 5.2. The request also needs the `thinking-binding-controls-2026-08-01` beta header. Rewriting the type to `adaptive` for a measurement run does not change the check's verdict.